A Claude for Government tenant administrator who wants to know, across the whole agency, which organizations are blocked and where to resolve each issue opens Readiness in the tenant view of the web portal. From that same view, which takes in all of the tenant's organizations, the administrator can step into a single organization's admin view by selecting that organization's name.